During a security incident, people should make the containment calls, the disclosure calls and the customer-communications calls, while automation gathers evidence, enriches it, correlates it and documents it. The aim of this division is that human decision speed is never rate-limited by collecting evidence or producing write-ups. This is the answer that Anthropic's Zero Trust for AI agents guide gives to attackers who move faster than analysts can respond: humans remain in the loop, but their time shifts from bookkeeping to decisions.